An unfiltered list of Claude Enterprise invites mixes `pending`, `accepted` and `expired` entries, with the newest at the top. That is the default of the Admin API's `GET /v1/organizations/invites`. An admin who only cares about lapsed invitations, or about any other subset of the three states, narrows the result in the query string. The parameter is `statuses[]`, passed once for each state wanted, for example `statuses[]=expired`.